The **Data retention** page of a workspace in the Claude Console is where a platform turns on Enterprise Frontier Safeguards (EFS) for an existing workspace. On that page, select **Enterprise Frontier Safeguards**, choose your bucket for both storage settings, and choose your key if you use one. Then save. These steps don't apply to the Default Workspace or to a workspace on Legacy zero data retention (Legacy ZDR), and a workspace linked to one customer has its own rules.